# Owner briefing: features that are on before anyone acts

After the HIPAA configuration is applied to a Claude Enterprise organization, Claude Code (local mode) and Cowork (local mode), meaning sessions on a member's own computer, fall under the Business Associate Agreement (BAA). Availability and coverage are still separate questions, and several features are usable by default. Owners should tell members to keep protected health information (PHI) out of anything that is available but not covered.

| Feature | Default | What changes it | BAA |
| --- | --- | --- | --- |
| Local MCP servers that a member configures on their own computer | Available | Managed settings or the Claude Desktop policy can turn them off | Not covered |
| Skills and plugins stored on the member's computer | Available in the terminal and Code tab, off in Cowork | Managed settings turn them off in the terminal and Code tab. The **Skills** setting turns them on in Cowork | Not covered |
| OpenTelemetry export to your own monitoring tools | Available | Session content, which Cowork events include by default, can be left out | Not covered |
| Bypass permissions mode in the terminal and Code tab | Available | Managed settings can turn it off | Covered |

Data exported through OpenTelemetry is the organization's responsibility.

Bypass permissions mode, which lets Claude act with fewer approvals from the member, differs from the other rows. The BAA applies to it, and the organization chooses whether to allow it. Cowork handles permission modes separately: "Automatically approve" is covered but stays off until an Owner enables it in **Organization settings > Capabilities**, and "Skip all approvals" cannot be used at all.